A gateway alias may not reveal which Claude model it serves, so Claude Desktop on 3P needs to be told before it can give that ID the model's effort levels and limits. The value is a Claude model ID such as `claude-sonnet-5`, and it may carry a region prefix, a date or capital letters. Writing `sonnet-5` has no effect because `claude-` is missing, and a model unknown to Claude Desktop is ignored by the picker. The value goes in the `behavesAs` attribute of the `inferenceModels` entry.

```json
{"name": "team-gateway-alias", "behavesAs": "claude-sonnet-5"}
```